Two engineers at a property-management startup have argued for a week about a new Claude API feature. One wants to script every call to Claude in a fixed order. The other wants to hand Claude some tools and a goal and let it find its own way.

The first design is a workflow, a series of calls to Claude through predetermined steps. The second is an agent, in which Claude figures out how to complete a goal with the tools provided. The decision between them comes down to how well the developers understand the task. To settle it, they can try to picture the exact flow that Claude should go through. If they can, or if the app's UX limits users to a set of tasks, they use a workflow. If they aren't sure exactly what task or task parameters Claude will get, they use an agent.